# Review: corrections to a draft handout on installed artifact apps

A colleague drafted tips on Install as app, the beta feature in Claude Desktop that installs an artifact Claude made as a desktop app. Each claim below needed a fix.

**Draft:** "Our zero data retention for Claude Code extends to these apps."
**Correction:** It doesn't. At the beta launch, an organization with zero data retention (ZDR) for Claude Code can install apps once an owner turns on Artifacts and Install as app, but the apps aren't covered by ZDR.

**Draft:** "Don't uninstall an app, or you'll lose the artifact."
**Correction:** Uninstalling (File > Apps, select the app, "Uninstall") removes the permissions you allowed and doesn't delete the artifact. The app goes to the Trash on macOS, and its shortcuts are removed on Windows. A Dock, taskbar, or Start pin has to be removed separately.

**Draft:** "Installing takes a snapshot that works offline."
**Correction:** The app is still the same artifact and changes whenever any editor changes it. You must be online and signed in to Claude Desktop to open it. If the artifact is deleted, taken down, or no longer shared with you, Claude usually offers to uninstall the app when you open it.

**Draft:** "Requests from the app don't use up my plan."
**Correction:** Both building the app and its requests to Claude count toward the plan's usage limits.

**Draft:** "On a Mac, have Claude's computer use click through the app to test it."
**Correction:** At launch, Claude can see an installed app when it uses a macOS computer but can't click or type in it.

**Draft:** "Install your slide deck as an app."
**Correction:** Artifacts made from a template such as Docs, Slides, or Sheets can't be installed at launch, and neither can legacy artifacts or live artifacts from Claude Cowork.